Suppose ten Claude Enterprise members all inherit their limit from the same group. Each of the ten is measured against their own spending, and one heavy user does not eat into a shared group pot, because no such pot exists. This is how a group spend limit behaves in the Spend Limits API: it supplies the default amount for each member individually.